Bank-feed lines still waiting to be coded are what flag a Zoho Books ledger as needing attention at month end. In Anthropic's Small Business plugin, the month-end-prep skill shows their number twice: broken down by account in Step 2, and in the "Needs attention" row of the summary block in Step 6. Claude gets the number by calling `list_bank_accounts` with `filter_by=Status.Active`, whose result for every bank and cash account includes `current_balance`, `bank_balance` and the count itself, `uncategorized_transactions`.